In Claude Code, `/feedback`, `/bug`, and `/share` all report through one path, and until v2.1.212 `/bug` and `/share` were simply aliases of `/feedback`. A single environment variable therefore turns off all three, together with Claude-drafted feedback: `DISABLE_FEEDBACK_COMMAND` with the value `1`. A configuration that still uses the earlier name, `DISABLE_BUG_COMMAND`, continues to be accepted. In a `settings.json` file the entry looks like this:

```json
{
  "env": {
    "DISABLE_FEEDBACK_COMMAND": "1"
  }
}
```